`thinking_delta` and `signature_delta` are the events used to stream Claude's thinking output in a Messages API response. A streamed message can hold several kinds of content blocks, including `text`, `tool_use` and `thinking`, and these two events belong to thinking. If the stream is interrupted, a thinking block cannot be partially recovered.